**Splitting my Claude ticket classifier into a tree of smaller ones looks like mere tidying. Does it change the quality of the results?**

It can. The advantage of hierarchical classification, where a top-level classifier hands each ticket to a sub-classifier, is greater nuance and accuracy. You get to write a different prompt for each parent path in the tree.

A prompt under Billing Questions, for instance, can concentrate on telling Invoice Clarification from Payment Processing and Refund Requests, while the prompt under Technical Issues deals with its own intents. Classification on the Claude API becomes more targeted and context-specific as a result, which can improve accuracy and give more nuanced handling of customer requests. Measure the gain on your own test cases.